Aisha runs releases for a mobile app. Her saved Claude Code prompt needs two separate values each time, a target and a version number, while another prompt just needs a free-form sentence passed along whole.

Slash command files handle both cases with dynamic arguments, as the plugin-dev command-development skill describes. `$ARGUMENTS` stands for all arguments as a single string, which fits the free-form sentence. `$1`, `$2` and `$3` are positional arguments, each standing for the argument in that place, which fits her release prompt:

```markdown
---
description: Deploy to environment
argument-hint: [environment] [version]
---

Deploy to $1 environment using version $2
```

Here the first argument fills `$1` as the environment and the second fills `$2` as the version.